**Q: So my scores are a bit of a mess. One engineer rated things 1–5, some values are raw simulation outputs, and a few are 1–10 ratings from an older study. How does the trade-study-report skill cope with that?**

That mix is expected, since scores rarely arrive on one scale. The trade-study-report skill in the Claude for Manufacturing plugin tells Claude to normalize them, meaning convert them onto one comparable scale, before applying any weights. It also requires the work to be shown: the raw value, the scale it came from and the normalized value appear side by side. The skill's reason is that a reviewer checking the math needs to see both raw and normalized figures, or the weighted total is unverifiable even when it is correct.